`line` reports the model line that a Claude model belongs to. Anthropic added the field to the Models API on October 1, 2026, and both `GET /v1/models` and `GET /v1/models/{model_id}` began returning it. For Claude Opus 4.5 and for Claude Opus 4.6, the reported value was `opus`. Code that reads the field has to allow for `null`, the value given for a model that belongs to no line. Its purpose is grouping models without parsing their IDs.